A mobile game programmer keeps a single Claude Code session open from morning until evening. He fixes a crash before lunch, moves on to a menu redesign, and ends the day on build scripts, all in the same conversation. His costs for these long days bother him, and he suspects the morning's work is still being carried along.

Anthropic's on-demand webinar "Maximizing Value from Claude Code" addresses how to cut the cost of long sessions. It teaches when to use three Claude Code commands:

```
/clear
/compact
/rewind
```

The webinar's stated aim is that a user is "never paying to re-send a finished task." In the programmer's case the crash fix is such a task: it was done by noon, and paying to send it again during the menu work buys him nothing. The webinar's lesson is about timing, meaning which moment calls for `/clear`, `/compact` or `/rewind`.